Under the HIPAA configuration in Claude Enterprise, a Claude Code or Cowork feature that no setting can enable is labeled "Not available." One that starts disabled but that an Owner can enable in Organization settings is labeled "Off until an Owner turns it on." A feature that members can use without any Owner action is labeled "Available," with the caveat that features inside Cowork or Claude Desktop's Code tab wait on an Owner first turning on Cowork or that tab. These labels describe access, and coverage under Anthropic's Business Associate Agreement (BAA) is reported separately.